A journal referee has asked Hana, a neuroscientist, exactly how one of her plots was generated and which software packages were involved. She made the figure with Claude Science in Claude and has been scrolling back through the chat, trying to piece together the steps from memory.

There is a direct way to get this. In Claude Science in Claude, she opens the figure and selects **Details**, which shows the code and packages behind it. The same works for a table. This takes the place of the Provenance feature in the old Claude Science desktop app, which has closed. From the **Details** view, Hana can read off the code that produced the plot and the packages it used when she writes her reply to the referee.